**The four finance tools and their parameters**

`get_stock_price`, `convert_currency`, `calculate_compound_interest` and `get_market_news` are the finance tools in the demo library of the Claude Cookbook's Python recipe "Tool search with embeddings". Their input schemas divide parameters as follows:

- `get_stock_price` requires `ticker` and optionally accepts the boolean `include_history`.
- `convert_currency` requires all three of `amount`, `from_currency` and `to_currency`.
- `calculate_compound_interest` requires `principal`, `rate` and `years`, while `frequency` is optional.
- `get_market_news` requires `query` and optionally accepts `limit`.

A parameter counts as required when it appears in the `required` list of the tool's `input_schema`.